Every quarter, the operations lead at a bakery franchise tidies Slack by deleting channels for stores that have closed. A developer who builds training material from Claude Tag conversations noticed that the sessions from those channels vanished along with them.

In the Compliance API, Claude Tag session transcripts have no default retention period, and neither do other remote session transcripts (sessions in the cloud). The absence of a default period doesn't guarantee that they stay. Three actions delete Claude Tag transcripts: removing a channel, deleting the channel in Slack, and disconnecting a Slack workspace. After any of them, the Compliance API cannot return the transcripts.

Because the developer doesn't control when the tidy-up happens, the dependable approach is to export Claude Tag transcripts to the franchise's own archive at the moment they are ingested, well before a channel is touched.